**Q: I've got two subagent prompts to combine into one, and in a couple of places they say opposite things. How does the single-agent-loop-kit want that handled?**

It wants the conflict surfaced rather than settled quietly. In step 2, "Merge two subagents," Anthropic's single-agent-loop-kit says not to pick a side silently where the two prompts contradict each other, and to list the conflict in `PLAN.md` for the owners.

For the rest of the prompt, start by reading both prompts and both tool lists side by side. Keep the procedure and domain knowledge from each. Delete the instructions the two agents had about each other, since one agent now does both jobs. The kit's example of such a line is "you need a tracking id, ask the router to call orders first."